**Splitting work among agents: what is shared and what is not**

Parallelization, specialization and escalation are the usual patterns for spreading work over several agents in Claude Managed Agents. Each agent keeps its own tools, MCP servers and context inside a separate session thread, while the sandbox, filesystem and vault credentials are common to all. Because credentials belong to the session and MCP servers belong to individual agents, the developer needs to provide a credential covering every MCP server that any of the agents uses. A single coordinator hands out the work to its roster, and the arrangement is called a multi-agent session.